`/claude-api hillclimb` is the tuning command in the upkeep step (Step 5) of Anthropic's single-agent-loop-kit.

```
/claude-api hillclimb
```

It iterates on a skill or a tool description against the eval, the evaluation on which the kit scores changes. The kit attaches one piece of advice to the command: "Give it one target at a time." It appears under the heading "Tune, then trim cost".